**Troubleshooting: "your organization or Workspace must have data retention enabled"**

*Symptom.* A Claude API request to a model such as Claude Fable 5.1 returns an error like this:

```
In order to access this model, your organization or Workspace must have data retention enabled.
```

*Cause.* The request went to a Covered Model from a Workspace where data retention is off. Covered Models need 30-day data retention. An organization on zero data retention (ZDR) can't use them without it unless Anthropic has expressly authorized that, for example under Enterprise Frontier Safeguards.

*Diagnosis.*

1. Identify the Workspace that the failing API key belongs to. ZDR organizations configure retention Workspace by Workspace in the Claude Console, so having it on in a different Workspace doesn't help this key.
2. Go to the **Workspaces** page at platform.claude.com/settings/workspaces, click the menu button to the right of that Workspace, and select "Data retention." The status reads either **Zero data retention** or **30 day retention**.

*If it shows Zero data retention,* retention has to be turned on for this Workspace from the **Data retention** page (platform.claude.com/settings/privacy).

*If it shows 30 day retention and the error continues,* consider how recently the change was made. It normally applies to new requests right away, but in rare cases it takes up to an hour. It affects only requests sent after retention was turned on, so send a new request to test. Also confirm that the organization already has access to the model, since requests succeed only on that condition.

*What not to do.* Don't replace the key. Once retention is on, the Workspace's existing API keys work with Covered Models, and new keys aren't needed.